After an Okta token matches under Claude API Workload Identity Federation, the federation rule specifies a target service account, a workspace, an OAuth scope and a token lifetime. Anthropic's example fills these in, alongside a reference to the registered issuer, as this excerpt shows:

```json
"issuer_id": "fdis_...",
"target": { "type": "service_account", "service_account_id": "svac_..." },
"workspace_id": "wrkspc_...",
"oauth_scope": "workspace:developer",
"token_lifetime_seconds": 600
```

The prefixes distinguish the IDs: `fdis_` for the issuer, `svac_` for the service account and `wrkspc_` for the workspace. The example rule carrying these values is named `okta-pipeline`.